Fewer lost deals was the benefit that Vambe co-founder Diego Chahuán linked to context retention, the ability to resume an earlier chat with its details intact. By his account, Claude could return to a customer conversation from three days earlier and recall the topics covered, the prices quoted and the objections raised. The Claude Platform case study on Vambe, which names Sonnet 3.5 and Claude Opus 4.5 elsewhere, does not assign this behavior to one version.